Asking Claude in a public Slack channel or a DM about what was said in a private channel won't work, even when Claude is a member of that private channel. Membership lets it work inside the private channel, and the contents stay out of reach from everywhere else. DMs follow the same inside-only rule. This is how Claude Tag, Claude in a Slack workspace, treats private channels and direct messages.